A platform engineer at a logistics company has built a server that lets an AI assistant look up shipment records. It follows the MCP open standard, so it is an MCP server, and it runs on a machine inside the company's private network. The dispatch team wants Claude to use it, and the engineer is asking how Claude can reach a server that sits on an internal network.

The feature that fits is MCP tunnels. An MCP tunnel connects Claude to an MCP server located inside a private network, which is where the shipment server runs.

For setup, the engineer should go to the Claude Platform docs and open the page titled "MCP tunnels". The material used to sit under connectors in the Claude apps docs, and it has since moved to the Claude Platform docs.